**Claims in a JWT assertion for MCP's OAuth Client Credentials extension**

A JWT assertion, the signed token that a client presents as proof of identity under the OAuth Client Credentials extension for the Model Context Protocol (MCP), typically includes five claims:

- `iss` holds the client ID, as the issuer.
- `sub` holds the client ID, as the subject being authenticated.
- `aud` holds the authorization server's issuer identifier, as the only value.
- `exp` holds the expiration time.
- `iat` holds the issued-at time.